When Claude watches alerts or investigates incidents in Slack through Claude Tag on-call, the charge goes to the organization, and it is billed as usage. An organization on the Team or Enterprise plan that wants a ceiling on this cost each month has a way to set one: it can cap on-call work with a monthly spend limit.